**List External Storage and Get External Storage (Claude API, beta)**

List External Storage and Get External Storage are the two GET endpoints in the Claude API's External Storage beta. External Storage is a bucket in the organization's own cloud account that has been registered with the API.

```
GET /v1/organizations/external_storage
GET /v1/organizations/external_storage/{external_storage_id}
```

The first path lists the organization's External Storage, with the newest first. The second path takes an `external_storage_id` and gets that one External Storage in the organization.